**`environment_updated` activity (Claude Compliance API)**

`environment_updated` is the `type` of the `EnvironmentUpdated` object, one of the activities returned by `GET /v1/compliance/activities` in the Claude Compliance API. It records that an environment was updated. The object has an `actor`, an `environment_id` string holding the tagged ID of the updated environment, and an `updates` array listing the field-level changes applied in that update. Four further fields are optional: `id`, `created_at`, `organization_id` and `organization_uuid`. Either of the two organization fields can also be null.